A consultant named Helen finished a client engagement last month, yet she suspects Claude Code on her laptop is still signing in with the identity she set up for that project. She wants to confirm it and go back to her own credentials.

Running `/status` in Claude Code confirms the active credential source and the profile name. If it shows the Anthropic credential profile from that project, she can stop using it. Helen had selected it with the `ANTHROPIC_PROFILE` environment variable, so she unsets that first:

```bash
unset ANTHROPIC_PROFILE
```

The unset step applies only if the variable was set. She then authenticates another way, such as running `/login` or setting `ANTHROPIC_API_KEY`. The same steps are an option when Claude Code reports `Anthropic profile login expired` and the profile is no longer wanted.